**The four review dimensions of the Engineering plugin's code-review skill**

The Engineering plugin in Anthropic's GitHub repository anthropics/knowledge-work-plugins includes a skill named code-review, defined in `engineering/skills/code-review/SKILL.md`. The skill directs Claude to examine code changes with a structured lens made of four dimensions: security, performance, correctness and maintainability. Each dimension has its own checklist.

*Security* has the items that concern attackers and exposed data. The list names SQL injection, XSS (cross-site scripting) and CSRF (cross-site request forgery), flaws in authentication and authorization, secrets or credentials left in code, insecure deserialization, path traversal, and SSRF (server-side request forgery).

*Performance* looks for wasted work. It includes N+1 queries, where one query is followed by a further query for each result, along with unnecessary memory allocations, algorithmic complexity such as O(n²) in hot paths, missing database indexes, unbounded queries or loops, and resource leaks.

*Correctness* asks whether the code does the right thing under awkward conditions. Its five items are edge cases (empty input, null, overflow), race conditions and concurrency issues, error handling and propagation, off-by-one errors, and type safety.

*Maintainability* concerns the people who will read and change the code later. The skill lists naming clarity, single responsibility, duplication, test coverage, and documentation for non-obvious logic.

Security and performance each have six checklist lines, while correctness and maintainability each have five.